# Code review: a script that adds a Workspace member

A teammate submitted this call to Create Workspace Member, the Claude API's beta endpoint for adding a user to a Workspace:

```bash
curl https://api.anthropic.com/v1/organizations/workspaces/members \
    -H 'Content-Type: application/json' \
    -H "Authorization: Bearer $ANTHROPIC_API_KEY" \
    -d '{
          "workspace_id": "wrkspc_01AbCdEfGhJkLmNpQrStUvWx",
          "user_id": "user_01WxYzAbCdEfGhJkMnPqRsTu",
          "workspace_role": "workspace_billing"
        }'
```

**Comment 1: the Workspace ID is in the wrong place.** `workspace_id` is a string path parameter, so it goes into the URL between `workspaces/` and `/members`. The body has only two parameters: `user_id`, the string ID of the User being added, and `workspace_role`, the role that the new member gets. Please drop the third key.

**Comment 2: this role cannot be requested.** The body's `workspace_role` has the type `BetaNoBillingWorkspaceRole`, and it cannot be `workspace_billing`. The allowed values are `"workspace_admin"`, `"workspace_developer"`, `"workspace_restricted_developer"` and `"workspace_user"`. Choose one of those four.

**Comment 3: authentication is fine.** Passing the key as a Bearer token in the `Authorization` header is correct, so keep that line as it is.

Revised version, using `workspace_admin` to stand in for whichever permitted role the author settles on:

```bash
curl https://api.anthropic.com/v1/organizations/workspaces/$WORKSPACE_ID/members \
    -H 'Content-Type: application/json' \
    -H 'anthropic-version: 2026-10-21' \
    -H "Authorization: Bearer $ANTHROPIC_API_KEY" \
    -d '{
          "user_id": "user_01WxYzAbCdEfGhJkMnPqRsTu",
          "workspace_role": "workspace_admin"
        }'
```

With these changes, the URL identifies the Workspace through `$WORKSPACE_ID`, and the JSON body describes only the user and the role.